To save time, an engineer on a physical-therapy exercise app wants to copy each account row wholesale into the record that identifies that customer's Claude API traffic to Anthropic. Those rows include diagnoses and treatment notes, which are protected health information (PHI).

That shortcut isn't allowed. The record is a Claude Platform user profile, and PHI must stay out of it because the user profiles API isn't a HIPAA-eligible service. The rule covers the whole user profile, including `metadata` and the fields in `external_user_details`.

Leaving the data out doesn't block attribution. For an end customer who uses your product, every user profile field is optional, and no identifying information is needed. The engineer can call `POST /v1/user_profiles` with only a `reference_id` that holds no health information, then store the `uprof_` ID that comes back.